`kind: "judge"` marks a `Metric`, one grading criterion in a hillclimb/v2 `state.json`, as a float score accompanied by an `explanation` for each rep. Its `scale`, the upper bound of the raw score range, is 10 unless set otherwise. That default matches the `"float"` kind and differs from `"binary"`, whose default is 1.

```json
{ "id": "helpfulness", "label": "Helpfulness", "kind": "judge" }
```